Write-only secrets depend on a recent enough Terraform release. For that reason, a project that manages Anthropic resources through the beta `anthropics/anthropic` provider should be on Terraform 1.11 or later. A second setup step concerns version control: the lock file goes into the repository, which means committing `.terraform.lock.hcl`.